**Artifacts already on this computer** is a list on the last screen of an import into Claude Desktop on third-party (3P). It names designs and slide decks that were already on the new device, which an import doesn't update even if they changed on the old device. To replace one, the user deletes it under **Artifacts** on the new device and imports the same export file again. That delete also removes the artifact's comments and any changes made on the new device.